**Questions and answers: Claude Cowork and a team's existing tools**

*What kind of work did business teams give Claude Cowork?*
According to Anthropic's post of April 9, 2026, operations, marketing, finance, legal and similar functions did not hand over their core work. They handed over what surrounds their most critical tasks, such as research sprints, project updates and collaboration decks.

*Which company connected it to Jira?*
Zapier did, along with Slack and its org database, in order to surface engineering bottlenecks. Anthropic reported that the results were a prioritized roadmap, team-by-team analyses and a dashboard, and that Product and Design Ops afterwards copied this for themselves.

*How did a venture firm use it?*
Airtree built a board prep workflow. By Anthropic's description, it draws on competitor news, Slack updates and a portfolio company's Drive, cross-referenced against the previous prep.

*What did Jamf build?*
Anthropic wrote that Jamf converted its seven-facet performance review into a 45-minute guided self-evaluation. Similar workflows for incident response and vendor reviews followed.

*Can meeting content be brought in?*
Yes. On April 9, 2026, Zoom launched an MCP connector, an integration that brings Zoom meeting material into Claude Cowork. It supplies transcripts and smart recordings together with AI Companion meeting summaries and action items, so that conversations held on Zoom can feed agentic workflows in Cowork. Zoom is added from the connector directory in Claude's settings.